**Endpoint types in the clinical-trial-protocol skill**

The clinical-trial-protocol skill in Anthropic's life-sciences repository classifies a primary endpoint into one of three types for sample size calculation:

- **Continuous:** a mean change or score change, such as "Mean change from baseline in systolic blood pressure".
- **Binary:** a proportion, success rate or response rate, such as "Proportion of participants achieving treatment success".
- **Time-to-event:** survival or time to progression.

The skill notes that time-to-event is not commonly used for a primary endpoint in Phase 2/3 trials, but is possible.